**A variable holding the wrong ID**

The deployment config of a pet-adoption matching service already has a variable called `workspace_id`, with a value starting `wrkspc_`. The developer wants his AWS key policy to list the workspaces that his encryption key is meant for, and reaches for that variable.

It holds a different identifier from the one the policy uses. For customer-managed encryption keys (CMEK), an AWS KMS key policy can name workspaces by their compartment IDs. A compartment ID is the UUID that Anthropic gives each workspace for encryption.

A quick check tells the two apart. A value that begins with `wrkspc_` is the workspace ID, and the compartment ID has the form of a UUID. The developer adds a second variable for the compartment ID and uses that one in the key policy.